# Two lifetimes in Claude Managed Agents: the sandbox and the transcript

A Claude Managed Agents session runs an agent inside a sandbox whose configuration comes from an environment. With a `type: cloud` environment, each session gets its own isolated sandbox, a fresh Linux container, even when several sessions reference the same environment ID. Filesystem state is not shared between sessions.

A fresh container per session can suggest that nothing about a session is kept. The session itself is a stateful resource, however, and its transcript persists until you delete it. Removal is an action that the developer takes: a transcript that nobody deletes is still stored. Environments follow a similar pattern and persist until they are archived or deleted.

Session statefulness is noted together with the product's status for zero data retention (ZDR). Managed Agents is not eligible for ZDR, with one exception: self-hosted Managed Agents under Legacy ZDR. Self-hosted sandboxes run on your own infrastructure, and the exception needs both conditions, the self-hosted setup and Legacy ZDR. A cloud sandbox fails the first condition, so a `type: cloud` environment is not ZDR eligible.

Three endpoints carry this data-handling status:

* `/v1/agents`
* `/v1/sessions`
* `/v1/environments`

Calls to any of the three are not eligible for HIPAA, and they are not eligible for ZDR outside the self-hosted Legacy ZDR case. The status therefore covers calls about agents and environments as well as calls about sessions. Cloud sandboxes are in beta on every model.